**Org chart image to JSON?**

*I only have our org chart as a picture. Can Claude give me something my code can parse, with the reporting lines in it?*

Claude can convert unstructured information in an image into structured JSON. The Claude Cookbook transcription notebook (Python SDK, model `claude-opus-5-5`) sends an org chart image with this prompt: "Turn this org chart into JSON indicating who reports to who. Only output the JSON and nothing else." The recorded result is nested JSON using `name`, `title` and `directReports` fields. One branch of it:

```json
{
  "name": "Rachel Parker",
  "title": "VP Sales",
  "directReports": [
    {"name": "Michael Gross", "title": "Manager"},
    {"name": "Kim Dole", "title": "Manager"}
  ]
}
```

The nesting under `directReports` shows who reports to whom.